**Do I have to announce that each item is finished?**

A developer at a bike-rental company is writing a Python loop for a fleet-report agent on Claude Managed Agents (beta, header `managed-agents-2026-04-01`) in a self-hosted environment. She is about to add her own "finished" call at the bottom of the loop.

The work poller, `work.poller()`, already covers that. Its `auto_stop` option (TypeScript: `autoStop`; Go: `AutoStop`) controls whether the poller posts a stop signal for each work item once the loop body finishes with it. The default is `True` in Python and `true` elsewhere.

Two designs need it set to `False` (TypeScript: `false`; Go: `param.NewOpt(false)`). One is a loop that calls `handle_item()`, the `EnvironmentWorker` method that handles a claimed item and posts the stop itself. The other is a loop that launches a sandbox for the item and moves on, where the worker in that sandbox must post the stop.